Corrections, working preferences, and project context carry from one session to the next in Claude Desktop on third-party (3P) because Claude records them in short Markdown files during tasks and rereads them when later sessions begin. Chat conversations outside a project gain the same read and write access from Claude Desktop 20.3155.0, with Claude for Government excluded. Access is read-only for a scheduled task that runs in the Claude tab outside a project. The feature behind these files is called memory.